# Choosing an age verification method for Claude

When Claude, Anthropic's consumer product, asks you to prove that you are 18 or over, the check is handled by a third-party provider, Yoti or Persona. Three methods are accepted. Available options may vary, so choose among the ones you are actually shown.

| Your situation | Method | What you do |
|---|---|---|
| You have no ID document within reach | Facial age estimation | Take a selfie |
| You have a passport, driving license or national ID card | ID verification | Photograph the ID and upload it from your device |
| You already have the Yoti app | Yoti's Digital ID app | Share a verified "over 18" attribute |

**Facial age estimation** suits someone who wants to begin without a document. The provider's technology looks at your selfie and estimates how old you are. This route does not guarantee that you will avoid showing a document, because you may be asked for an ID if more information is needed.

**ID verification** relies on a document instead of an estimate. Passports, driving licenses and national ID cards are examples of what can be used, but the accepted IDs differ by country and by provider. For a check with Yoti, the full list of supported documents is at https://developers.yoti.com/identity-verification/supported-documents.

**Yoti's Digital ID app** is the option for people who have that app already. Rather than taking a selfie or photographing a document, they share the app's verified attribute stating that they are over 18.